Anthropic's application form for EDR vendors is how an endpoint detection and response (EDR) vendor that isn't on the approved list asks to join the integration that runs sensors in the local Claude Cowork virtual machine. The vendor is the one who applies. A customer whose vendor is missing should ask that vendor to apply and, if the customer has an Anthropic account team, let the team know it needs the vendor. The integration is in beta for Team and Enterprise plans on Claude Desktop.